**Q: Browser toolset, TypeScript SDK: which of my checks run before the driver sees a call, and in what order?**

With the beta browser toolset (`browser_toolset_20260801`), the Anthropic TypeScript SDK runs three hooks that you supply before a call reaches your driver, the subclass of `BetaAbstractBrowserToolset20260801` that controls the browser.

The policies come first, and each applies to one member tool. Your `urlPolicy` runs on `navigate`, and your `filePolicy` runs on `file_upload`. After that, your `confirm` runs, and it runs on every call.

A `navigate` call therefore passes through `urlPolicy`, then `confirm`, then your driver. A `file_upload` call passes through `filePolicy`, then `confirm`, then your driver. A `left_click` call matches neither policy, so `confirm` is the hook that sees it.